`claude_artifact_exported` is a Claude Compliance API activity type that covers several ways of exporting. It is recorded when a person exports a Claude Docs document from its page on claude.ai, saves a file from an artifact's page, or sends a Claude Docs, Sheets or Slides file to Google Drive. It also covers Claude or an artifact's code exporting a document through the Claude Docs connector. In GET `/v1/compliance/activities` results, one export can record more than one activity, and some exports by an artifact's code are not recorded.